**Why couldn't Fountain just automate hiring with ordinary rules? What problem was it trying to solve with Claude?**

Fountain's view was that the work was too nuanced for fixed rules. Salim Jernite, Chief Product Officer at the frontline workforce management platform, said in Anthropic's case study that Fountain set out to reduce the manual effort needed to screen, onboard and support high volumes of frontline workers. In Jernite's words: "Our goal was to automate tedious tasks that were too nuanced for rules-based systems, such as evaluating candidate fit, interpreting worker feedback, and resolving support issues, all while ensuring compliance and accuracy."